**Monday's inbox: routing five spend requests at a Claude Enterprise company**

An administrator opens five tickets about Claude spending. Only some of them call for a Usage and Cost Analytics API report by claude.ai project and project tag, which is a beta feature (beta header `analytics-usage-cost-2026-08-24`). A project tag is a label that the organization attaches to a claude.ai project. It consists of a key such as `cost_code` and a value such as `CC-4410`.

*Ticket 1: "Each department covers the work in its own projects. What did each project spend last month, and under which code?"* A single report grouped by project and project tag answers both halves. Charging work to a cost center, a client-matter number or some other code is a main use of these reports.

*Ticket 2: "Feed per-project usage and cost into our finance database."* This also goes to the report. So do questions about which projects are the most expensive and requests for the figures of one project or one code.

*Ticket 3: "I just want a CSV, and I don't write code."* The administrator sends a link to the spend by project or tag page, claude.ai/admin-settings/usage/projects. The reply carries two caveats: the page covers only the periods that it offers, and its totals include tags set on chats and sessions.

*Ticket 4: "Cap how much each member can spend."* Reports by project and tag aren't the tool for this. The ticket is rerouted to the Spend Limits API.

*Ticket 5: "Do the same breakdown for our Claude Console organization."* Project and project tag reports exist only for Claude Enterprise organizations. For the Console organization, the administrator uses the Usage and Cost Analytics API to break cost down by workspace.